A marathon organizer's developer inherits a Google Kubernetes Engine (GKE) cluster and is filling in the sandbox settings for a course-mapping agent. The handover note says only that name resolution "isn't the standard setup," so the developer asks the previous owner which one it is.

The answer decides one line in `cma-values.yaml`, the values file for the `cma-sandboxes` chart of self-hosted Claude Managed Agents. With `platform: gke`, two DNS setups need an extra line. Cloud DNS for GKE, which Autopilot clusters use, takes this one:

```yaml
gke: {dns: cloudDns}
```

NodeLocal DNSCache takes a different value and also an upstream address:

```yaml
gke: {dns: nodeLocalCache, kubeDnsUpstreamIP: <address>}
```

This command prints the address to put there:

```bash
kubectl -n kube-system get svc kube-dns-upstream -o jsonpath='{.spec.clusterIP}'
```

The line is added before the chart is installed, and only if the cluster uses one of those two setups.